**True or false: five claims about CMEK on Claude Platform**

Each claim below concerns customer-managed encryption keys (CMEK), the feature that encrypts covered Claude Platform data with a key the customer manages.

**"Backups fall outside the key."** False. Backups and snapshots inherit the key. Data that the Batch API and the Skills API store at rest is encrypted with it too.

**"The Playground in the Claude Console works exactly as before."** False. A workspace that uses the customer's key loses two Playground features, **History** and **Share**. The browser also stops saving new prompts and responses.

**"A colleague's email address is encrypted with the customer's key."** False. Names, email addresses, and profile pictures are account data for users in the organization, and Anthropic's key encrypts them. Preserved records belong to the same category: Anthropic can preserve specific records in three narrow cases, and those records are under Anthropic's key.

**"A feature that stores data under Anthropic's key keeps working after CMEK setup."** True. Such features stay available, although their data isn't encrypted with the customer's key. Some of them, though not all, can be turned off in **Settings**.

**"Organization webhooks (beta) are unaffected by the state of the key."** False. The feature remains available on the Claude API in a CMEK organization, but endpoints can depend on the Default Workspace's key. For as long as Anthropic can't use that key, the endpoints that depend on it lose their events.